**CLAUDE.md size in Claude Code**

CLAUDE.md is the markdown file of persistent instructions that Claude Code reads at the start of a session, and its size has consequences at two levels. Once a file runs past 200 lines, it consumes more context and may reduce adherence, meaning that Claude might follow the instructions less consistently. At the much larger size of over 4 MiB, Claude Code skips the file.